**I'm partway through a rebase and Claude Code's diff panel looks frozen. Is it broken?**

It's holding still on purpose. While a merge, rebase, cherry-pick, or revert is unfinished, the diff panel (opened with `/diff` in fullscreen rendering, Claude Code v2.1.287 or later) continues to display the changes it last read from git. This stops the operation's incoming changes from flooding the panel. After you finish the operation, the panel catches up at its first refresh, for example the next time Claude edits a file. The panel refreshes whenever Claude edits a file or runs a shell command.